Noor has spent two evenings on a connection failure in her astronomy-club server, which uses the Model Context Protocol (MCP). She has checked the logs, tested with the MCP Inspector (the interactive testing UI for MCP servers), reviewed her configuration, and verified her environment. Her draft plea for help reads, "Server won't connect, any ideas?" and she does not know where to post it.

MCP has two support channels, both on GitHub. One is GitHub issues, at https://github.com/modelcontextprotocol/modelcontextprotocol/issues. The other is GitHub discussions, at https://github.com/modelcontextprotocol/modelcontextprotocol/discussions.

Her draft also needs substance. A request for help should provide four things: log excerpts, configuration files, steps to reproduce the problem, and environment details. Noor attaches the relevant log lines and her configuration, lists the actions that trigger the failure, and describes her setup. Before posting, she sanitizes the logs and removes credentials from the configuration.